`thinking: {"type": "disabled"}` is accepted by Claude Haiku 5.5 at effort `high` or below, but it cannot be combined with `block_binding`: a Claude API request carrying both gets a 400. The `block_binding` field works on this model only alongside `thinking: {"type": "adaptive"}`. As a result, the `drop_block` mode, which drops thinking blocks invalidated by a history edit so that the request isn't rejected, does not exist for Claude Haiku 5.5 requests that have thinking disabled.